**Q: I keep seeing "Hanover Park" in the Claude marketplace. What is it, exactly?**

Hanover Park is a plugin listed in the Claude marketplace, and its job is to connect Claude with the data that a user holds in Hanover Park. The listing describes the purpose in one line: "Run your investment firm in real-time with access to portfolio, accounting, performance and LP data." That line names four kinds of data, which are portfolio data, accounting data, performance data and data on LPs (limited partners). The real-time wording is the listing's own description of the plugin.